Two things are true at once for a session that is active in Slack while an admin takes tools away. The session hears that its access changed, and it might still hold the plugins and instructions that came with those tools. This is what follows a Bundle detach in Claude Tag, where a Bundle is the named set of access attached to the channel or workspace. Claude Enterprise organizations trigger it by deleting a Bundle target (one attachment) with the beta Claude Tag API.